**Reading Claude's reply after a findings post**

After Claude Code (v2.1.227 or later) tries to put cloud review findings on a `github.com` PR, Claude's reply tells you what happened. A link straight to the comment means **Posted**. A link to the pull request, with no duplicate comment created, means **Already posted**, because an earlier post of that same review got there first. An explanation of what went wrong means **Failed**, and you can copy the findings from your terminal and post them yourself. These are the posting outcomes of ultrareview, the research preview started with `/code-review ultra`.